**Capturing and reusing an MCP server's tools in Python**

To hold a Model Context Protocol (MCP) server's tools fixed, capture them from one Messages API response and feed them into the next request. In the Python SDK code below for Claude Opus 5.6, only the toolset changes between calls: it gains a `tools` list built from the `mcp_tool_listing` block. Both calls go through `client.beta.messages.create` with the MCP connector beta `mcp-client-2026-09-15`.

```python
import anthropic

client = anthropic.Anthropic()
mcp_servers = [{
    "type": "url",
    "url": "https://example-server.modelcontextprotocol.io/sse",
    "name": "example-mcp",
    "authorization_token": "YOUR_TOKEN",
}]
messages = [{"role": "user", "content": "What tools do you have available?"}]

def send(toolset):
    return client.beta.messages.create(
        model="claude-opus-5-6",
        max_tokens=1024,
        betas=["mcp-client-2026-09-15"],
        mcp_servers=mcp_servers,
        tools=[toolset],
        messages=messages,
    )

first = send({"type": "mcp_toolset", "mcp_server_name": "example-mcp"})
listing = next(block for block in first.content if block.type == "mcp_tool_listing")
second = send({
    "type": "mcp_toolset",
    "mcp_server_name": "example-mcp",
    "tools": [
        {"name": tool.name, "description": tool.description, "input_schema": tool.input_schema}
        for tool in listing.tools
    ],
})
```